Keiko's team built a help-desk bot that looks up articles in their own knowledge base and glues the hits into one long string for Claude. She would like each hit to travel as a separate item, labeled with its heading and its origin.

The Claude Messages API has a content block shaped for retrieved passages: `type: "search_result"`. It carries a `content` array of text blocks, a `source` string and a `title` string. Two further fields are optional: `cache_control` and a `citations` configuration.

```json
{
  "type": "search_result",
  "source": "https://help.example.com/reset-router",
  "title": "Resetting your router",
  "content": [{"type": "text", "text": "Hold the reset button for ten seconds."}],
  "citations": {"enabled": true}
}
```

Keiko creates one such block per article. Because `content` must be an array of text blocks, even a one-paragraph hit is wrapped as `{"type": "text", "text": ...}` rather than sent as a bare string.